To add a skill to a Claude Code plugin, give it its own folder, such as `my-skill/`, holding `SKILL.md` together with `references/`, `examples/` and `scripts/`. In a plugin called `my-plugin`, the main file then has the path `my-plugin/skills/my-skill/SKILL.md`. The plugin root also contains `.claude-plugin/plugin.json`, `commands/` and `agents/`. Anthropic's plugin-dev plugin describes this layout in its skill-development skill, which places every plugin skill under the plugin's `skills/` directory.